**Naming format and length in Claude Tag prompts**

A Claude Tag prompt for an artifact, meaning a document, page, chart or file generated from a Slack discussion, should state two things: the format and the length. Asking Claude for "a doc" leaves both open and gets a guess. Asking for "a one-pager with a decision section" fixes both and gets the intended artifact. A customer reply request can set its length the same way, with a limit such as "Keep it under 150 words."